**Autocomplete doesn't list the model I want**

*Xcode offers no constant for my model ID. Do I wait for a package release, or can it work out the settings from the name?*

You don't need to wait, but nothing is inferred from the name. In Claude for Foundation Models (beta Swift package, OS 27 betas), build a `ClaudeModel` yourself, state what the model accepts, and pass it as `name:`:

```swift
let model = ClaudeModel(
  id: "claude-experimental-x",
  capabilities: .init(samplingParams: false, effortLevels: [.low, .high])
)
ClaudeLanguageModel(name: model, auth: auth)
```

This declares a model with no sampling parameters and two effort levels. The lack of a guessing shortcut is intentional. Capabilities decide which fields go into each request, and a field that the model rejects produces a hard error.